"Why did it try again after that 409 but give up at once on the 400?" asks a developer testing an auction-listing writer built on a Claude API SDK. The SDK decides in two steps after each failed attempt.

First it looks for an `x-should-retry` header in the response. When the header is there, its value, `true` or `false`, settles the question whatever the status is. Without that header, the SDK retries connection errors, timeouts, and the statuses 408, 409, 429, and 500 and above. A 400 is outside that list, so with no header the error goes straight to the calling code, while a 409 is inside it.

Teams using the Go SDK should expect one difference: it retries some create methods in fewer cases than this general rule describes.